**Files owned by automation in anthropic-sdk-python**

`.stats.yml` and `.github/workflows` in anthropic-sdk-python belong to the generator that produces most of the SDK from the OpenAPI spec. The repository's CLAUDE.md says to avoid editing them, because the next codegen push rewrites them and a change tends to conflict. A second group belongs to release-please, the release automation: `src/anthropic/_version.py`, `.release-please-manifest.json` and `CHANGELOG.md`. Release-please rewrites those three in each release PR, so a manual edit is overwritten or conflicts with it.